A new product manager tags Claude from whichever Slack window happens to be open. One day she asks about a repository from an unrelated channel, away from the engineers who would want to follow up and from the conventions they set.

With Claude Tag (Claude in Slack), the starting place matters. Where a thread begins determines three things: what Claude can reach, who else can pick the work up, and which standing conventions apply. In a channel, Claude works with that channel's connections, the tools an admin linked for it, such as GitHub or Drive. In a one-to-one DM, it works with her own claude.ai connectors, and only she sees the work.

Before typing, she now picks the place that has the tools the job needs and the people who should see it. Repository questions go to the engineering team's channel.